**Q: I'm writing types for our Claude Tag client. What does the attach call return, and can I assume there will only ever be two kinds?**

The Attach Bundle endpoint of the beta Claude Tag API (`POST /v1/organizations/claude_tag/bundles/{bundle_id}/targets`) returns a Bundle Target, typed `BetaClaudeTagBundleTarget`. It represents one Bundle attached to one Slack channel or one Slack workspace. The type is a union of `BetaClaudeTagSlackChannelBundleTarget` and `BetaClaudeTagSlackWorkspaceBundleTarget`, told apart by the `type` field, which is `"slack_channel"` or `"slack_workspace"`.

Don't treat those two as a closed set: more types of target can be added. Give your client a fallback branch for a `type` value it doesn't recognize.